Unpausing comes last when a cron-scheduled deployment in Claude Managed Agents (beta) depends on an archived subagent or on a model that is retiring or retired. The deployment keeps one agent version, so the repair starts with the agent: drop or replace the subagent, or apply the changes for the model. Next, a deployment update that repeats the agent ID in `agent` (C#, Go: `Agent`) brings in the latest version. Only then, if the deployment is paused, is unpause called.